**Q: I raised effort to `xhigh` for a hard refactoring job and the Claude API refused. I'd rather keep `xhigh` than back down. What has to give?**

Your thinking-off setting, assuming this is the 400 you received:

```text
output_config.effort 'xhigh' is not supported when thinking is disabled on this model. Use effort 'high' or below, or enable thinking.
```

Some Claude models limit effort while thinking is off. On them, pairing `xhigh` or `max` with a thinking type of `"disabled"` or `"between_tools"` triggers this `invalid_request_error`. To keep the higher level, drop the `thinking` field or request adaptive thinking:

```json
{
  "thinking": {"type": "adaptive"},
  "output_config": {"effort": "xhigh"}
}
```

Despite the phrase "enable thinking", don't send `"enabled"`, which these models reject. The alternative is leaving thinking off at `high` or below.